Does accepting Anthropic's Platform Zero Data Retention terms in your Claude API organization reach the organization you run on a cloud platform? It does when the two are linked in the Verification Portal, the cloud organization isn't HIPAA-ready, and one particular setting is in place. For cloud-platform organizations, ask your Anthropic account team to check that setting, which is named **Customer use**.